Sana is migrating a large codebase, and Claude has split the job among several helpers that have been busy for a while. She wants her terminal back, presses `←`, and gets a prompt saying that some number of them would stop.

The job is a Claude Code dynamic workflow, and the helpers are its subagents. When a workflow still has subagents running, backgrounding the session into agent view (a research preview feature) brings up the `Background this session?` dialog, which says how many would stop. If Sana backgrounds anyway, those subagents stop. They do not continue from the point they reached: they start over from the beginning when Claude relaunches the workflow in the background session.

With the helpers well along, she runs `/tasks` to see what is running and chooses `Stay` so that they finish first. Afterwards she can background the session.